After walking through a client's kitchen, a cabinet installer has phone photos and a page of scribbled measurements. Turning them into a quote takes him days, and getting it signed takes longer.

The proposal-builder skill in the Claude Small Business plugin is made for that gap. It turns notes, photos or an RFP (a request for proposal) into a priced proposal, and it sends the proposal for signature once he approves. Its default tools include Docusign, Canva, Gmail, Google Drive, Intuit QuickBooks, Square, Stripe and Xero.

He needs a Pro, Max, Ultra, Team or Enterprise plan. In Claude on the web or desktop, he selects Customize, then Plugins, opens Discover, selects Small Business, then Add, and connects his tools when asked. He starts the job by typing `/` and picking proposal-builder or by describing it in plain English, then reads the proposal before approving.